Session and event filters in Claude Managed Agents expanded on May 6, 2026, when additional filtering and sorting options became supported. For sessions, the filter was status. For events, there were two: type and creation time. Claude Managed Agents is the fully managed harness, launched in beta under the `managed-agents-2026-04-01` header, for running Claude as an autonomous agent.